After restricting the tag "Projects," Yuki finds that Claude still opens files under its child tag "Orion." It also reads a deck that a partner company tagged with its own "Projects" marking.

Both results follow from the matching rules of sensitivity label blocking, in beta for Claude Enterprise plans, which keeps Claude from content with chosen Microsoft Purview labels. Sublabels, the labels nested under a parent, are separate: blocking a parent doesn't block them. Yuki, an Owner, opens "Blocked sensitivity labels," clicks "Add labels," and selects each sublabel too. Sublabels created later aren't blocked automatically, so she has to add those as well.

The partner's deck is a different case. Only the connected tenant's own labels work. Content labeled by another Microsoft Entra tenant has that tenant's labels, and her list doesn't match them.